An organization without a default workspace gets a `400` from its webhook management requests, and the default workspace is where Anthropic stores the endpoints. Two input problems lead to the same status: a `url` that breaks the endpoint URL rules, and a create request with no event types listed. For those two, read the error message, which explains the problem. All three cases belong to organization webhooks, a beta Claude API feature managed through the Admin API.